**Q: Agent Approval Check workflow YAML: which triggers and permissions?**

The example workflow for Agent Approval Check, the anthropics/claude-code-action action that requires human approvals on agent-authored PRs, looks like this:

```yaml
name: agent-approval-check
on:
  pull_request_target:
    types: [opened, synchronize, reopened, ready_for_review]
  issue_comment:
    types: [created]
permissions:
  contents: read
  pull-requests: write
  statuses: write
jobs:
  check:
    if: github.event_name != 'issue_comment' || github.event.issue.pull_request
    runs-on: ubuntu-latest
    steps:
      - uses: anthropics/claude-code-action/agent-approval-check@main
        with:
          required_approvals: 2
          agent_emails: noreply@anthropic.com
          agent_logins: claude[bot],claude-code[bot]
```

It has two triggers: `pull_request_target` with four event types, and `issue_comment` for newly created comments. It grants read access to contents and write access to pull requests and statuses. The `if` line guards the job, so an `issue_comment` event runs it only when the comment is on a pull request.